Halfway through planning a distribution partnership in Claude, startup founder Jiho Liu realizes the deal needs a lawyer. Jiho asks whether a legal project can begin from the conversation already open, and whether the lawyers would be the firm's regular ones.

General Legal, a law firm, says yes to both. According to the firm, the General Legal connector lets users kick off new legal projects right from the conversations and workflows they are already in, "leveraging the same elite counsel in a new, seamless package."

The firm names four things that happen through Claude: opening matters, asking questions, responding to the attorney's comments, and downloading the redlined document. Jiho could open a matter for the partnership from the planning conversation, put questions to the attorney, reply to comments as they arrive, and finish by downloading the redline, all in Claude.